**`nest_asyncio.apply()`**

`nest_asyncio.apply()` permits nested event loops in Python. The Claude Cookbook RouterQueryEngine notebook (March 1, 2024), which uses LlamaIndex with Claude, calls it near the start for convenience. The call is necessary only in a Jupyter notebook. Jupyter runs an event loop behind the scenes, so starting a second loop to make async queries nests one loop inside another, and that is normally not allowed.

```python
import nest_asyncio
nest_asyncio.apply()
```